Managing an organization's membership through Anthropic's organization API comes down to four tasks: seeing all members, looking up a single member, changing a member's role, and removing a member. Each task has its own operation, named List Users, Get User, Update User and Remove User respectively. The shared base path is `/v1/organizations/users`, and the three operations that act on one person add `/{user_id}` to it. Together these operations are the Users endpoints.